Dana manages a sales team and asked Claude to build a pipeline forecast as a spreadsheet. Two days later the deal amounts have changed in the sales app that her company connected to Claude, yet the cells still show the old figures. She suspects that something is broken.

Nothing has failed. Claude Sheets, the spreadsheet built into Claude and available in beta on Pro, Max, Ultra, Team, and Enterprise plans, can't pull live data from connected apps. The cells have no running feed from those apps.

To bring current numbers in, Dana can import a CSV file, import from Google Sheets or Excel, paste from Excel or Google Sheets, or type in the cells directly. She can also give the new figures to Claude and ask it to update the forecast, which counts toward her usage limits.